**Images and documents in a deployment's initial user message have the same source options in Anthropic's Terraform provider, don't they?**

They differ by one option. In the `anthropic_beta_deployment` data source, the `image` block under `initial_events.user_message.content` has a single read-only attribute, `source`, which is the source of the image data. It has three attributes: `base64`, `file` and `url`. A document source has those three plus `text`, which holds plain text content, and an image source has no `text` attribute. The blocks also differ one level up, because a `document` block has `context` and `title` beside its `source`, while an `image` block has `source` alone.